**Q: Started a session on `claude-sonnet-5-5`, want `claude-opus-5-5` for the hard part. Switch via session update?**

No. After a Claude Managed Agents (beta) session is created, exactly two parts of its agent configuration can change: `tools` and `mcp_servers`. The `model`, `system` and `skills` values stay as they were at creation, so this session remains on `claude-sonnet-5-5`.

The moment to choose differently is when you create a session. Agent configuration overrides let a new session run with `model`, `system` or `skills` values other than the ones saved on the agent. To work with `claude-opus-5-5` when the agent is saved with another model, create a session and supply a `model` override at that point.